The `server` block in the Helm values is where a Kubernetes deployment of self-hosted Claude Managed Agents takes its email settings. Put the `mail` and `console` settings under `config` in the `server` block that you already have. A second `server` block causes silent loss, since Helm keeps only the last of two blocks with the same name and shows no error.

```yaml
server:
  config:
    mail:
      host: smtp.example.com
      from: cma-server@example.com
      recipients:
        - alerts@example.com
      username: mailer
    console:
      url: https://cma.example.com
```